**Q: I've administered HubSpot for years. Am I right that the cleanup checklist in the small-business plugin's `crm-autopilot` skill is written in HubSpot's own field names?**

Yes. The `crm-autopilot` skill in Anthropic's small-business plugin names HubSpot fields throughout its deal cleanup checklist. Last activity is `notes_last_updated`, the next step is `hs_next_step`, the stage is `dealstage`, the close date is `closedate`, and the deal size is `amount`. The remaining two checks are not single fields: associated contacts are read from the deal associations, and notes hygiene looks at the notes on the deal. The same seven checks also run on Salesforce, where they read fields on `Opportunity` instead.